# What Customers Said About Claude for Microsoft 365

Anthropic's announcement of Claude for Microsoft 365, its add-ins for Excel, PowerPoint, Word and Outlook, included several customer quotations. Each is a customer's own account.

**On adoption at ServiceNow.** One quote read: "Claude for M365 is being rapidly adopted by ServiceNow. Claude does the work in Excel itself, instead of asking us to move content between tools, driving step change in productivity."

**On executive email.** Another customer said they can instruct Claude to assemble a style guide out of an executive's prior written communications. The aim is for their EAs (executive assistants) to draft emails in that executive's voice. The customer added that the team would never have time to set this up by hand.

**On investment analysis.** A third customer said their investment professionals "live in data and analytical models, and Claude for Excel meets them there." According to the quote, analysts use the add-in "to build and update coverage models, separate signal from noise, and pressure-test their work."

**On complex models.** A fourth customer said that Claude in Excel lets their teams produce an initial version of complex models faster. The teams can then focus on refining the model, pressure testing inputs and assumptions, and exploring more scenarios and trade-offs. The customer credited this with "richer and deeper discussions with our clients earlier."

Three of these four quotations name Excel, and the remaining one concerns email drafting.